# Server-side and client-side tool loops compared: keeping a reminder visible

A turn-scoped system message in the Claude Messages API is a `role: "system"` entry with `clear_at: "next_user_message"`, available in beta with the header `mid-conversation-system-clear-at-2026-08-21`. How often an application must send one depends on which kind of tool loop is running.

| | Server-side loop, or a turn continued after `pause_turn` | Client-side loop |
|---|---|---|
| Adds a `user` message? | No | Yes, each `tool_result` message |
| Effect on the reminder | Keeps rendering, since assistant turns never clear it | Cleared by that message |
| Application's job | Leave it in place | Append a new copy after each `tool_result` message |

In the client-side case, collect the round's results into one user message and put reminders behind it. A `user` message immediately after the system message returns a 400 error. Claude Sonnet 5.5 might ignore a reminder that follows every tool result, so send them less often on that model.

Prompt caching follows the same rules in both loops. It is active only when the request includes `cache_control`, as the top-level automatic caching field or an explicit breakpoint; the system message creates no cache entry. The breakpoint belongs on the last block of the preceding user turn:

```json
[
  {
    "role": "user",
    "content": [
      {
        "type": "tool_result",
        "tool_use_id": "toolu_07",
        "content": "...",
        "cache_control": { "type": "ephemeral" }
      }
    ]
  },
  { "role": "system", "clear_at": "next_user_message", "content": "Cite the row counts you found." }
]
```

When the reminder clears, that breakpoint and any earlier one still match, and with the breakpoint there only the intervening assistant turn is reprocessed. Moving `cache_control` onto the reminder's own block fails validation with `cache_control is not permitted on a turn-scoped system message`, because cleared messages are never in a cache key. Automatic caching skips them too.